Realistic smoke tests are a habit at a hotel chain, where the guest-messaging developer usually replays yesterday's actual conversations against any new environment. His organization has a Legacy Zero Data Retention (ZDR) arrangement, so he assumes a replay minutes after saving the workspace is harmless.

That assumption fails for a workspace where Enterprise Frontier Safeguards (EFS, in beta) was just turned on in Claude Models on Google Cloud (Anthropic managed). The bucket chosen under **Sealed Safety Data storage** may not be in use yet. Until the selection takes effect, Sealed Safety Data might go to Anthropic-managed storage, and a Legacy ZDR arrangement doesn't change that.

During this window, the workspace should receive only test requests that contain no sensitive data. He swaps the replay for made-up prompts, such as a question about late checkout from an imaginary guest.